`--scope` on `claude mcp add` and `claude mcp add-json` chooses where Claude Code saves an MCP server. The scopes these commands can write to are `local`, `user`, and `project`. When you leave `--scope` off, the server goes into `local`. The `managed` scope isn't writable from these commands, since Claude Code reads its servers only from the organization's managed settings, so pick one of the three writable scopes instead.